**Calling Sign Out User with curl**

The Claude API's Sign Out User endpoint, in beta for Claude Enterprise organizations, takes a POST with no body. `$USER_ID` holds the ID of the member to sign out, and `$ANTHROPIC_API_KEY` holds the API key.

```bash
curl https://api.anthropic.com/v1/organizations/users/$USER_ID/sign_out \
    -X POST \
    -H 'Content-Length: 0' \
    -H 'anthropic-version: 2026-10-21' \
    -H 'anthropic-beta: admin-user-sign-out-2026-10-08' \
    -H "Authorization: Bearer $ANTHROPIC_API_KEY"
```

Of the two `anthropic-` headers, `anthropic-version` is optional and `anthropic-beta` is required.